"No such file" keeps appearing in a home-network troubleshooting bot. The bot, built on `claude-opus-5-6`, has a custom REPL that the developer runs on the customer's router box, and it also has the Claude API's code execution tool. Claude saved a ping log through the REPL, then looked for it with code execution.

The cause is that two computers are involved. Offering code execution next to client-provided tools that also run code, such as a Bash tool or a custom REPL, puts Claude in a multicomputer environment. Code execution happens inside Anthropic's sandboxed container. The client tool runs somewhere else, in an environment the developer controls. In this setup Claude can sometimes pick the wrong tool, or behave as though both sides share state. The remedy is a system prompt that spells out the difference between the two environments.